**I work at a retailer, and our AI pilot began with a lot of energy and then went nowhere. I'd assumed we were an outlier. Does Anthropic treat that as rare?**

No, Anthropic describes it as the usual pattern. The article announcing its Enterprise AI Transformation Guide for Retail says that "Most enterprise AI initiatives start strong and stall fast." Anthropic wrote that it had spent the past year working with retail organizations at different stages of that journey. Some of them were stuck in what it called "pilot purgatory", while others were scaling AI across thousands of employees.